"Where do I store the client secret for the command-line sign-in?" asks the administrator of a veterinary-scheduling product. She runs a self-hosted Claude Managed Agents server and wants her developers to sign in from their shells with their company accounts.

There is no secret to store. Terminal login for a self-hosted Claude Managed Agents server uses a native application, also called a "public" application, registered in the OpenID Connect identity provider. She gives it three properties:

* It has no client secret.
* It uses the authorization code grant with PKCE.
* Its redirect URI is `http://127.0.0.1/callback`.

That URI doesn't suit every provider. Microsoft Entra ID needs `http://localhost/callback`, and a provider that requires the port in the URI needs a fixed one, such as `http://127.0.0.1:8123/callback`. Developers then add a matching `-listen` flag when they log in.